**If I set `sshHostProgramsPreinstalled` to `true`, only root-installed code can run under the SSH user's account, correct?**

That overstates what the key does. With `sshHostProgramsPreinstalled` set to `true`, Claude Desktop stops uploading its remote server and Claude Code for SSH remote sessions. It runs both from `/usr/libexec/claude-desktop-ssh`, a folder on the host owned by root. Other code running under the SSH user's account is unaffected, so the key is not a security boundary against that account.

Devices need Claude Desktop 6.6395.0 or later for the key, or 6.6395.1 or later on a Mac. It works only with Linux hosts, because Claude Desktop refuses any other host while the key is on.